**Q: Am I right that the Operations plugin's status-report skill leaves severity levels and risk matrices to a different skill?**

That's correct. The status-report skill, part of the Operations plugin in Anthropic's knowledge-work-plugins repository, directs you to the risk-assessment skill for risk matrix frameworks and severity definitions. What status-report itself supplies is the report layout, including a Risks and Issues table whose columns are the risk or issue, its impact, the mitigation and the owner. When you need a framework for rating how severe a risk is before you put it in front of leadership, risk-assessment is the skill that `/status-report` names for that purpose.